**Q: I work in freight and someone mentioned a FlitIQ add-on for Claude. What does it let me do, and can I use it with any FlitIQ account?**

The plugin is called FlitIQ — FMCSA Carrier Intelligence, and it is listed in the Claude marketplace. From inside Claude, it lets you do four kinds of things: look up U.S. motor carriers, check CSA safety scores, verify insurance, and save carriers to your FlitIQ pipeline. Not every account qualifies. The plugin requires a FlitIQ Pro or Team subscription, so you need one of those two plans before you can use it in Claude.